Someone on Anika's product team changed a Code Artifact, and she wants the content as it stood in one particular earlier version so she can compare the two. Her download script also shows a progress bar based on total size.

The Claude Compliance API endpoint Download Code Artifact Version Content takes both the Artifact's ID and the version's ID:

```
GET /v1/compliance/apps/code/artifacts/{artifact_id}/versions/{version_id}
```

The content of that one version is streamed as the response body itself. It arrives in chunks, and the response has no `Content-Length` header. Anika's script therefore cannot read the total size from that header, and it should keep consuming chunks until the stream ends. For the other half of her comparison, the Artifact's current content is available from `GET /v1/compliance/apps/code/artifacts/{artifact_id}/content`.